Replacing a stored secret on a schedule assumes that the Claude Tag API can still edit the Bundle credential, and activity in claude.ai can break that assumption. A credential that your own code added is no exception: after a change in claude.ai, it can become read-only, meaning that the API reads it but refuses to update or delete it. People then change it in claude.ai. In this beta API for Claude Enterprise organizations only, the refused rotation shows up as status `400` with the error code `credential_read_only`.